The **Client authentication** tab is where a confidential OAuth app for signing in with Claude (beta) gets its credential settings, and you use it after the app exists. During creation in the Claude Console, a confidential client (an app with a back end) defers that work by clicking **Continue** and then **Skip for now**. A public client has no such setup and finishes the form with **Create**.